**Q: Managed Agents environment, cloud-hosted, open network access. What's the call?**

Use `client.beta.environments.create` in the Anthropic Python SDK. Set the config's `type` to `"anthropic_cloud"` and its `networking` to `{"type": "unrestricted"}`:

```python
import anthropic

client = anthropic.Anthropic()

env = client.beta.environments.create(
    name="proposal-meridian",
    config={"type": "anthropic_cloud", "networking": {"type": "unrestricted"}},
)
```

Claude Managed Agents is in beta, and the call sits under `client.beta`. The name `proposal-meridian` comes from the Claude Cookbook's sales-proposal example, where a coordinator agent runs three specialists, one of which researches the prospect's industry with web search. That example installs `anthropic>=0.121.0`. Hold on to the returned object, because you pass `env.id` as `environment_id` when you start a session with `client.beta.sessions.create`.